**Seeing a status line script's errors on Windows**

The `main.log` entries in Claude Desktop on third-party (3P) don't contain what a status line program prints, so reading its errors means starting it yourself the way the app does. The status line is the organization text above the message box. For a `.ps1` script on Windows, open a new PowerShell window, set the location, `PATH` and `PSModulePath`, then pipe test JSON to `powershell.exe` with `-NoProfile -NonInteractive -ExecutionPolicy Bypass`. `$LASTEXITCODE` gives the exit code.

```powershell
Set-Location "$env:SystemRoot\System32"
$env:PATH = "$env:SystemRoot\System32;$env:SystemRoot;$env:SystemRoot\System32\WindowsPowerShell\v1.0"
$env:PSModulePath = "$env:SystemRoot\System32\WindowsPowerShell\v1.0\Modules;$env:SystemRoot\System32\WindowsPowerShell\v1.0\Modules"
'{"session_id":"test","cost":{"total_cost_usd":1.24}}' | powershell.exe -NoProfile -NonInteractive -ExecutionPolicy Bypass -File "C:\Program Files\Example\status-line.ps1"
"exit code: $LASTEXITCODE"
```